A Claude Desktop user whose earlier work never arrives in Claude Enterprise sees no error message. Perhaps the app started with the cloud provider, because a cloud provider key meant for removal remains set or, where those keys were kept on purpose, because the user has yet to choose **Or sign in with Claude.ai**. Perhaps the sign-in went to a different organization, or the computer didn't receive `importThirdPartyHistoryIntoOrgUUID` as a device policy. Other causes exist as well. The reason is usually recorded in the app's `main.log`.